**No determination means the client decides**

Sometimes a tool call in Claude Managed Agents (beta `managed-agents-2026-04-01`) reaches the permission check and no determination is made. The decision then falls to the client: the tool-use event is marked `"evaluated_permission": "ask"` and the call holds until a `user.tool_confirmation` with `allow` or `deny` arrives. Developers expect that outcome from `always_ask`. The policy that produces it through a missing determination is `auto`. Raw HTTP scripts built on `auto` tools should be ready to reply, and should reply `deny` when nobody is watching the run.